**Why a whole domain can be blocked from signing in to Claude**

Users are unable to sign in when their domain demands single sign-on yet has no identity provider, the SSO application that would handle the sign-in. The demand comes from two per-domain settings, **Require SSO for Claude** and **Require SSO for Console**, which admins enable for each domain as needed. Parent organizations meet them when using the multiple identity providers beta, available with centralized management on Enterprise plans and Claude Platform.